**Briefing: preparing a Zoom Team Chat support request**

*Based on the Team Chat troubleshooting guide in the partner-built Zoom plugin, anthropics/knowledge-work-plugins.*

**Before asking.** The guide recommends reading the error messages in the console or logs, verifying credentials, testing with curl or Postman, and reviewing Zoom's official samples.

**Credentials.** Its `verify-setup.js` script loads the environment with `require('dotenv').config()` and checks five required variables: `ZOOM_CLIENT_ID`, `ZOOM_CLIENT_SECRET`, `ZOOM_BOT_JID`, `ZOOM_VERIFICATION_TOKEN` and `ZOOM_ACCOUNT_ID`. Any that are absent are reported as missing.

**The right file.** Credentials can exist while the wrong file is loaded. Where an app keeps one `.env` file for the Team Chat API and another for the chatbot API, the runtime must load those files explicitly. A health/config endpoint should confirm the loaded config before anyone starts on OAuth logic.

**Client-side blocks.** `ERR_BLOCKED_BY_CLIENT` in the browser means that an extension, ad blocker or privacy filter stopped the request. Repeat the test in Incognito or with extensions disabled, and call the backend route with `curl` before reporting a server failure.

**Where to ask.**
- Zoom Developer Forum, devforum.zoom.us
- GitHub Issues on zoom/chatbot-nodejs-quickstart
- Developer Support, devsupport.zoom.us

**What to include.**
1. The Zoom app type (General App OAuth)
2. The full text of the error message
3. A sanitized code snippet containing no credentials
4. Steps to reproduce
5. Expected versus actual behavior